A recurring "Captured content is temporarily unavailable" 503 on the Compliance API local session messages endpoint counts as persistent when the organization uses a customer-managed encryption key. In that case, stop paging through that organization's transcripts and check the key's status in your key management service. The impact is limited in scope: transcripts belonging to other linked organizations can still be read, and session metadata is unaffected in every organization, including the one with the key problem.